**Q: I assumed the founder emails from the deal-sourcing skill end with a firm request for a meeting. True?**

Not quite, because the closing is meant to be a soft ask, such as "Would you be open to a brief conversation?" The deal-sourcing skill in Anthropic's anthropics/financial-services repository lays out a cold email to a founder or CEO in four parts:

1. A brief intro covering who the sender is and their firm. Claude asks the user for the firm intro if it isn't known.
2. Why the company caught the sender's attention, citing something specific about its product, market position or growth.
3. What the firm is looking for, framed as a partnership and not just a transaction.
4. The soft ask.